A developer who moves an application from an earlier Claude model to one of the latest may see factual status reports where self-congratulatory ones used to appear, wording that reads less like a machine, and no detailed recap at the end. These shifts belong to the default communication style of Claude's latest models: more direct, more conversational and less verbose than their predecessors. When a thorough summary matters, request it in the prompt, because the model might otherwise skip it to be efficient.